A response from the Claude Tag API (beta, Claude Enterprise only) can arrive while a channel's running sessions are still being ended in the background. This can happen when the request altered the channel's guest policy, even if it was a Set Up Slack Channel call. The same edit at the workspace level stops no session at that moment; instead, in channels inheriting the workspace's value, a session may end the next time it receives a message. The setting involved is `guest_policy`, which decides what Claude does while a Slack guest is present.